Before a board meeting, the chair of a furniture retailer wonders whether her own hopefulness about AI agents is unusual among senior leaders. Her company buys ready-made tools and builds none of its own.

The 2026 State of AI Agents Report, published on claude.com, put the question to a group much like hers: decision makers at director level and above who use only off-the-shelf AI agents. Asked how optimistic they were about the role AI agents would play at their organization in 2026, 54% said very optimistic and 42% said somewhat optimistic. The remaining answers, neutral, somewhat pessimistic and "too early to say," each drew 1%. When she cites the figures, she should keep the condition attached, since they describe that group of senior decision makers and not every respondent or every employee.